`/autofix-pr` and `/ultrareview` work from mobile and web over Claude Code Remote Control from v2.1.345, with feature-flag fetching on. Each one asks for a selection. After `/autofix-pr`, select **Start auto-fix** when the app asks, then give your instructions in the cloud session that starts, which runs on cloud infrastructure. After `/ultrareview`, select **Run ultrareview** when Claude Code asks.